**Q: Where do I see and manage my Claude API keys? I can't find the page.**

Claude API keys live in the Claude Console, on the API keys page at platform.claude.com/settings/keys. Log into your Claude Console account first, then open that address. From the page you can generate a key with the "Create key" button, or revoke an existing one by clicking the menu beside it (three horizontal dots) and choosing "Delete API key." This is also the page to visit if you suspect a key may be compromised, in which case Anthropic recommends revoking that key immediately.